An expense-reconciliation agent on the Claude API fetches one receipt, calls the model, fetches the next, and repeats. Each call feels quick, yet a monthly report takes a long time to finish.

For a multi-turn agent, the dominant latency term is often the number of calls, because each call pays its own time to first token (TTFT), the wait before output begins. The remedy is fewer calls and calls that overlap.

To cut calls, the developer can give the receipt tool bigger pages or let it accept several IDs at once, balancing that against input tokens and context growth. Predictable first lookups can run before the first model call, with results placed in the first user turn. For overlap, when the model calls several independent tools in one response, the application runs them concurrently and returns every result in a single user message, before any text.